Advanced features, the nuances of prompt engineering, and sophisticated troubleshooting are the subjects of the deep technical AI training that Anthropic recommends for one group of employees in particular. That group is the power users, whom Anthropic's Enterprise AI Transformation Guide also calls an organization's AI champions. The recommendation is part of the guide's Step 3, "Scale impact."